While comparing a Claude Enterprise MCP tunnel's page with the engineer's list of certificate authorities (CAs), an Owner may find a certificate or token that none of the Owners recognize and that isn't used by any cluster or host. The finding starts the compromised-tunnel response in every case. It also calls for revoking the item, unless the conditions for allowing an unrecorded CA are met and rule that out. The tunnel check labels such a certificate or token "unknown."